Disabling TLS versions or curves that are already in use can break connections, so preparing for the Claude API's P-384 certificates should add support without removing any. When the failing handshake involves an intermediary such as a proxy or gateway, the change belongs on the connections it makes outward. The setting to add on that side is TLS 1.3 or the `secp384r1` curve.